A gateway credential is what a developer holds when Claude Code is routed through an LLM gateway, a service the organization runs between Claude Code and the model provider. It takes the place of the provider key on the developer's side. The provider key itself stays server-side: the organization gives it to the gateway, which uses it to authenticate the requests it forwards. This arrangement applies whether the upstream is Anthropic's API or a cloud provider.